Push-to-talk mode is one remedy when Claude keeps interrupting you in voice mode, the spoken conversation feature of the Claude apps. You hold a button while talking and release it when done, which gives you more control over when Claude listens. Two other remedies are to shorten the pauses between your thoughts and, if possible, to move to a quieter place. Background noise can sometimes trigger false interruptions.